# Tutorial: moving a Java model listing to the beta namespace

This tutorial is for Java code that lists Claude models with a beta header and is upgrading to the SDK for Claude API version `2026-10-21`. In that version, the non-beta Models methods stop accepting betas. `ModelListParams` and `ModelRetrieveParams` in `com.anthropic.models.models` lose `betas()`, and their builders lose `betas` and `addBeta`.

Start from the old code:

```java
import com.anthropic.models.models.ModelListPage;
import com.anthropic.models.models.ModelListParams;

ModelListPage page = client.models().list(ModelListParams.builder()
    .addBeta(beta)
    .build());
```

1. Change both imports to the package `com.anthropic.models.beta.models`. The class names stay the same.
2. Replace `client.models()` with `client.beta().models()`.
3. Adjust code that handles results, since the beta methods return `BetaModelInfo` and the non-beta ones return `ModelInfo`.

The result:

```java
import com.anthropic.models.beta.models.ModelListPage;
import com.anthropic.models.beta.models.ModelListParams;

ModelListPage page = client.beta().models().list(ModelListParams.builder()
    .addBeta(beta)
    .build());
```

**Applying the recipe in other languages.** C# follows the same pattern. The non-beta `ModelListParams` and `ModelRetrieveParams` lose `Betas`, and `client.Beta.Models` takes identically named classes from `Anthropic.Models.Beta.Models`. Go differs, because the type name itself changes. `ModelGetParams` and `ModelListParams` have no `Betas` field, and the beta listing uses `anthropic.BetaModelListParams`:

```go
page, err := client.Beta.Models.List(ctx, anthropic.BetaModelListParams{
	Betas: []anthropic.AnthropicBeta{beta},
})
```

The beta namespace is `client.beta.models` in Python, TypeScript and Ruby, and `$client->beta->models` in PHP. The `ant` CLI uses `ant beta:models`, as `ant models` commands drop `--beta`.